**Seven Zoom references for a debugging session**

Seven reference areas are on hand when Claude debugs a failing Zoom implementation with the partner-built Zoom plugin. Two of them carry SDK names, meeting-sdk and video-sdk, and the other five are oauth, rest-api, webhooks, rtms and zoom-mcp. The skill that routes to this set of references is debug-zoom-integration, which is published with the rest of the plugin in anthropics/knowledge-work-plugins on GitHub.